ZDR, short for zero data retention, does not apply to Claude Managed Agents (beta) as a rule. The product is classed as not eligible, with one carve-out for self-hosted Managed Agents under Legacy ZDR. A Managed Agents session is a stateful resource, so its transcript persists after it is written and goes away when you delete it.